Time limits how many candidates a recruiter can talk to, even though recruiters would like to reach more of them. Having AI conduct the interviews widens the net, an outcome called "a win-win for recruiters and talent" in Anthropic's case study of Braintrust, a recruiting platform that uses Claude. The view belongs to Emma Teng, the company's Head of AI and Data.